**Pull request: remove the `seen_files` table from the file verdict path**

*Context.* This service is our AI security server for Inference hooks (Claude Enterprise). File checks are in beta. The table stored `file_name` and `size_bytes` for each file frame, and the handler denied a "duplicate" upload and skipped scanning for a "known" file. This change deletes the table and both rules.

*Repeat frames are normal.* One file can reach us several times, each frame with a separate `request_id` and a separate verdict. A document that a member attaches in a chat or a project can generate two frames with nothing linking them, and uploading the same file again generates another. The duplicate rule could therefore allow the first frame and deny the second for a single attachment. Verdicts now depend only on what the frame holds, so the same file always gets the same answer.

*The key was untrustworthy.* The caller can choose `file_name` and influence `size_bytes` and `media_type`, and none has to match the file. Anthropic can also clean or shorten the name. Anyone could have earned the "known file" shortcut for unchecked bytes, including bytes built to harm a parser.

*A familiar name can hide new bytes.* In a replacement upload, `file_name` belongs to the stored file and everything else in `file` describes the incoming one. No field separates a replacement from a new upload.

*The table was never complete.* Anthropic can refuse a file without sending a frame (one over our size limit, for example) or let it proceed without one (for example, when no file check covers it). When content must be sent and Anthropic can't read the file, there is no frame either, and our **Failure handling** setting decides.